Mei-Ling is a freelance developer with three Windows clients who each want Zoom video inside an existing desktop program. One program is native C++, one is an older forms-based C# tool and one is a WPF app. She wonders whether a single method of showing video will suit all three.

The `video-sdk/windows` skill in the partner-built Zoom plugin for Claude gives a different approach for each UI framework when integrating the Zoom Video SDK for Windows. Win32, the native C++ option, uses the SDK directly with the Canvas API. WinForms uses a C++/CLI wrapper, meaning a layer that exposes the native library to .NET, together with raw data. WPF also uses a C++/CLI wrapper, paired with BitmapSource.

So only her two C# projects call for a wrapper. All three guides sit in the skill's `examples/dotnet-winforms/README.md`, as options 1 (Win32), 2 (WinForms) and 3 (WPF).